The video library is already in the project, and a developer at a small yoga studio's software vendor now has to switch it on in code for the studio's remote classes. He asks what the first lines should look like.

According to the Flutter setup guide in the Zoom plugin, a partner-built Claude plugin in Anthropic's knowledge-work-plugins GitHub repository, initializing the Zoom Video SDK takes two Dart statements:

```dart
final zoom = ZoomVideoSdk();
await zoom.initSdk(InitConfig(
  domain: 'zoom.us',
  enableLog: true,
));
```

The first statement creates a `ZoomVideoSdk` object. The second calls its `initSdk` method with `await` and passes an `InitConfig` holding two settings: `domain` set to `'zoom.us'` and `enableLog` set to `true`. In the guide's order, this step comes right after installing the `flutter_zoom_videosdk` package with `flutter pub get`.